**Q: Our bot turns on auto-merge for the pull requests it opens. I assumed that had nothing to do with PR Steward. Could it be why PR Steward didn't start?**

It could. When Claude Code's PR Steward didn't start by itself on a bot's pull request on github.com, auto-merge being on is one of the causes to check, so look at whether that pull request has it enabled.

Rule out the other causes too. The bot must be listed in the `steward:` block of `.claude/skills/steward/SKILL.md`. An automatic start also doesn't happen if no check failed in the 24 hours after the pull request was last opened, reopened, marked ready for review, or pushed to. If PR Steward left a comment on the pull request, match that comment to its explanation first.